# Decision guide: raise, freeze, pause or remove a Claude Enterprise pooled budget

A pooled group budget (in beta on Claude Enterprise plans) is a shared monthly amount that every member of a group draws from. After it is set, an admin can change its state in several ways, and the options have different effects. The group's row is on the "By group/tier" tab under Spend limits in Organization settings > Usage, and "Edit limits" is in the row's menu.

| Goal | Action | Result |
|---|---|---|
| Change the shared amount | Enter a new amount | The new amount applies |
| Stop spending from the pool | Set the pooled budget to $0 | The group is frozen, and members can no longer spend from this pooled budget |
| Stop enforcing the pool but keep the number | Select "Paused" | The amount is kept but not enforced until "Set amount" is selected again |
| Get rid of the pool | Select "No pooled budget" | The pool is removed |

Removing the group's spend limit also removes its pooled budget, so leave the spend limit in place if the pool should stay.

Raising the amount is the choice when the pool has run out mid-month. Usage is then paused for every member until the budget is raised or resets for the new month, and a raise lets members send messages again right away.

Before deciding, look at the Pooled budget column on the same tab. It shows each group's pooled budget and this month's usage, with a bar that turns amber at 75% and red at 90%. A dash means the group has no pooled budget.

All of these changes are made in Organization settings. During the beta, pooled budgets aren't available through the Admin API.